# Who has to act after something is archived in a Linked billing app

Recovering from an archive often depends on people outside your team. This planning sheet is for OAuth apps that use Linked billing, the Claude API beta in which customers pay for Claude usage through their own Claude organization. Two resources matter: the operator service account, which bills linked customers, and the default workspace, where requests with customers' own access tokens run.

| What was archived | Your part | Outside party |
| --- | --- | --- |
| Operator service account | Agree on a time, unlink each customer in the Claude Console, then set a new operator | A person with the Admin or Billing role at each customer links again |
| Default workspace, too soon | Stop refreshing its customers, then choose a new default workspace | Customers who had a refresh token link again, and those without one approve again |
| Both | Contact Anthropic support, since the Console can't select a new service account | Anthropic support |

**Scheduling.** With an archived operator, every linked customer is involved, so arrange the time with their Admin or Billing contact before unlinking anyone.

**Tooling.** Automating that unlinking through the unlink endpoint is not possible, because the endpoint needs the archived account. It has to happen in the Console.

**Sorting customers.** After an early workspace archive, split your list by whether each customer had a refresh token, because that decides which request they receive.

**Vocabulary for outreach.** To approve again, a customer goes through the same approval as at first linking, with their existing user profile and no unlinking beforehand. To link a customer again, follow the procedure called Link a customer again, which covers each case.